A software architect at a retailer has been handed an idea for a returns agent and asks what should happen before anyone writes the prototype. In the five-phase playbook of Anthropic's forward deployed engineering (FDE) team, described in "How Anthropic's engineers turn ideas into AI agents" (December 7, 2026), two phases come first. Phase 1, Prioritize, decides three things: whether the work is agent-shaped (suited to an agent at all), whether it is worth building, and whether the organization is ready to build it. Phase 2, Discover and design, runs discovery on how the work is done today and then covers the design of the agent architecture, the agent platform, and the acceptance criteria. For the architect, that means studying the current returns process and designing the acceptance criteria ahead of the prototype, which arrives in Phase 3.